**Viewing saved memory on Claude's legacy memory experience**

Claude's saved memory can be opened from Settings. On the legacy memory experience (the older version of memory from chats), go to Settings > Your Claude and select "Open" or "Manage" next to Claude's memory; in the older Settings layout, go to Settings > Capabilities and click "View and manage memory." Claude Duet's working notes are not part of this view. Removing those notes requires deleting Claude Duet data.